Trap 6 of the QuickBooks report traps file in Anthropic's Small Business plugin says that the accounts payable (AP) aging summary "is not a source for anything, including a ranking," because its per-vendor totals are already net of credits. For what is overdue, what is due this week, what a vendor is owed and who is owed the most, skills read the AP aging detail report and total the rows themselves. Bills are totaled by due date, and credits are kept apart and reported as credits.